**Reading a dashboard that tracks Claude thinking**

Suppose an operations dashboard charts Claude API traffic to Claude Fable 5.2 (`claude-fable-5-2`) with adaptive thinking. These notes help whoever has to interpret the charts.

**Panel: share of replies with thinking.** Thinking is the work Claude does ahead of its answer. Under adaptive thinking, Claude makes the choice to think or not separately for each request, so a share below 100 percent is not a fault. Even one conversation can alternate between turns that have thinking and turns that don't, so an alert on any single turn without thinking would fire on healthy traffic.

**Panel: the same share, split by effort.** Effort governs the tokens Claude spends on the entire response, and that covers both how frequently and how deeply it thinks. For Claude Fable 5.2, expect the bars for `high` effort and the levels above it to sit close to the top, because at those levels the model thinks before almost every reply.

**Labels.** Keep thinking type and effort level as two separate dimensions. The value `adaptive` belongs under thinking type. If it shows up in the effort column, the logging is wrong, because it isn't an effort level.

**Panel: spend, split by `display`.** The `display` value decides how much of Claude's reasoning comes back for the developer to see. It is not a cost lever, because the full thinking is billed whichever value is chosen. For the same reason, the length of the visible thinking text is a poor stand-in for cost. No `display` value returns the raw thinking, so the dashboard never sees all the text that was billed.